The label `anthropic.com/role=server` selects the server Deployment of self-hosted Claude Managed Agents in the `cma-server` namespace on Kubernetes. During a database restore, query it with `kubectl` and store the Deployment's name in a shell variable:

```bash
server=$(kubectl -n cma-server get deployment -l anthropic.com/role=server -o jsonpath='{.items[*].metadata.name}')
echo "$server"
```

The `echo` line prints the name that was found. When it prints nothing, confirm that `kubectl` is pointed at the right cluster.